`MCP_SERVER_CONNECTION_BATCH_SIZE` and `MCP_REMOTE_SERVER_CONNECTION_BATCH_SIZE` are Claude Code environment variables that cap how many MCP servers connect in parallel during startup. The first covers local servers that use stdio and defaults to 3. The second covers remote servers reached over HTTP or SSE and defaults to 20. This example raises the local limit and lowers the remote one:

```bash
export MCP_SERVER_CONNECTION_BATCH_SIZE="5"
export MCP_REMOTE_SERVER_CONNECTION_BATCH_SIZE="10"
claude
```